To work out which of Google Cloud's two Claude services a project uses, inspect what is already in place. Request URLs with the host `claude.googleapis.com` point to Anthropic managed, the service where Anthropic operates the Claude API. So does `AnthropicGoogleCloud` appearing as the Python SDK client in the code. In the Google Cloud console, the matching clue is on the Claude Platform page, where the option carries the label Anthropic managed.